**Throwing out a partial answer on purpose**

To redo an unfinished Claude turn from its beginning, strip it from two places. Leave its content blocks and the resumption token out of the new request, and clear whatever the turn already printed for the user. A full context window needs attention beforehand, because in that case the conversation has to get shorter first. In Resumable Messages, which Claude Platform offers in beta, this recovery path is named Start again.